`EnvironmentWorker.run()` is the always-on worker loop for Claude Managed Agents self-hosted sandboxes, the environments created with `config.type: "self_hosted"` where tool execution happens on infrastructure you control. The method polls Anthropic's work queue and executes the session's tools inside one and the same process. It does not give each session a separate container. For that arrangement, write a thin orchestrator around the mid-level work poller (`client.beta.environments.work.poller(...)` in the Python SDK) and have it start a fresh container for every `work` item the poller yields.